A Remote Control connection in Claude Code 2.1.325 can drop when the user resumes or teleports. Two conditions trigger it: the connected session has a share link, or Claude Code is unable to check for one. To get the connection back, the user runs `/remote-control`. The commands that perform this disconnect before proceeding are `/teleport` and `/resume`.